**What a saved launch design process can ask of Claude**

A marketing team can have Claude follow a fixed routine on every launch design. Claude arranges the artboards you ask for, such as a LinkedIn square or a one-pager, according to the brand guidelines. It copies approved quotes, numbers and product lines exactly and says where each was taken from. It carries over the corrections you gave on the first launch design, and it finishes by listing any wording it wrote itself. These five steps make up the example skill, a saved process for Claude, named `launch-design-process`.